**Round 3 leads on train, round 4 leads on test**

Suppose two rounds of changes to a Claude app give conflicting results: the third scores best on cases whose transcripts the analyzer read while proposing fixes, and the fourth scores best on cases it never opened. Round 4 wins, and its score on the unread cases is the one to report. Both groups are run and scored in each round, which makes the comparison possible. This is the default train/test split, with the unread group as test.